On a fitness-coaching app, members chat with a coach during the day, and a job at 2 a.m. writes everyone's weekly training summary. Both use one Claude API key, and the dashboard shows a single average cost that explains nothing. The `/claude-api cost-optimize` workflow treats these as distinct traffic classes, meaning separate workloads, even though they share a key. An interactive path and a nightly job each get their own profile, their own ranking of cost levers and their own validation runs. A "cost per task" figure blended across classes means nothing, so the developer notes both classes while setting the scope and reports one number for a coaching chat and another for a weekly summary.